**Q: Writing a switch statement for Claude refusals. What do I branch on?**

Use the refusal category. A refusal on the Claude API has a category that takes one of several values, and each value is defined in three respects: what it covers, which models return it, and how to handle it. The handling guidance tells you what belongs in each branch of your switch. The model information tells you which branches are relevant for the models you call, so revisit the statement when you change models. Take the values and their definitions from the Refusal categories reference instead of collecting them from whatever shows up in your logs.